A freelance developer named Priya closes her computer at six and carries it home on the train. She wants an automated coding job to happen overnight, and she assumes she would have to leave the machine awake and plugged in on her desk for it to work.

Claude Code routines remove that requirement. A routine is a Claude Code automation, configured once with a prompt, a repo and connectors, that runs on a schedule, from an API call or in response to an event. Anthropic launched routines in research preview on April 14, 2026. They run on Claude Code's web infrastructure, so nothing depends on the user's laptop being open. Priya could set up a routine like Anthropic's example, "Every night at 2am: pull the top bug from Linear, attempt a fix, and open a draft PR," and it would run with her laptop shut in her bag.